Effort, a lever that trades cost for intelligence on Claude Platform, has a default level that depends on the model. Claude Sonnet 5.5 and Claude Fable 5.1 default to `high`. Claude Opus 5.5 and Claude Haiku 5.5 default to `medium`. For Claude Fable 5.2, the default on the Messages API is `high`.